An application that has not enabled the Claude API beta `mid-conversation-system-clear-at-2026-08-21` cannot use turn-scoped system messages, the `role: "system"` entries cleared at the next user message. It can still ask Claude Fable 5.1 to batch independent tool calls. Build the user message with its `tool_result` blocks first, and finish that same message with a text block holding the batching nudge: "First privately list what you need next; then request every item that doesn't depend on another's result in this one response."